**Q: Each of us on the team has started writing our own notes for Claude Code. Should we keep personal copies of CLAUDE.md, or is there a better home for it?**

Check the team's CLAUDE.md into Git, at the root of the repo. CLAUDE.md is the file that gives Claude your project's conventions, commands, architecture and common mistakes at the start of every session, and it is meant to be maintained by the whole team.

Committing it at the repo root does two things. Everyone shares one version, so Claude works from the same instructions for each of you. Changes to the file also get reviewed like code, so an edit to the instructions passes through the same review as any other change.